**How the MongoDB cookbook's self-hosted sandbox is built**

The anthropics/claude-cookbooks repository has a cookbook titled "Fraud Review Agent with MongoDB Atlas and Claude Managed Agents." Its Path B connects the agent to the database through a self-hosted sandbox, meaning a container that the user builds and runs on a host they control. The image lives in `managed_agents/mongodb_on_cma/self_hosted_sandbox/`. It bundles `python3` and `pymongo`, which lets the agent query MongoDB from its `bash` tool. It is a special-purpose image kept beside the notebook that depends on it. The general-purpose self-hosted sandbox demos, covering Docker and five cloud providers, are in the claude-quickstarts repository under `managed-agents/self-hosted-sandboxes`.

The design has two layers. On the host, `start.sh` builds the image and then execs a poller, `ant beta:worker poll`, with the option `--on-work on-work.sh`. Whenever the poller claims a work item, it invokes `on-work.sh`, and that script uses `docker run` to start a container for the session. The container's entrypoint is a second command of the same CLI, `ant beta:worker run`.

The `Dockerfile` pins the `ant` CLI, sets `WORKDIR /workspace`, and declares `ENTRYPOINT ["ant","beta:worker","run", …]`. Inside the container the CLI owns the heartbeat, backlog reconcile, SSE, the built-in toolset (`bash`, `read`, `write`, `edit`, `glob` and `grep`), and the force-stop of the work item on exit.

Work arrives by polling rather than by webhook. The webhook-started providers in claude-quickstarts differ on this point, since here `ant beta:worker poll` long-polls the environment directly. As a result, nothing on the host needs to be exposed to the internet.